`agent_toolset_20260401` is the prebuilt toolset of Claude Managed Agents, the hosted harness in which Anthropic runs the agent loop, tool execution and a sandboxed Linux container. An agent gets the toolset through this entry:

```json
{"type":"agent_toolset_20260401"}
```

It holds eight tools: `bash`, `read`, `write`, `edit`, `glob`, `grep`, `web_fetch` and `web_search`. Every one of them is on by default. When a tool returns more than 100,000 characters, which is about 25k tokens, the output automatically spills to a file in the sandbox and a truncated preview is given.